At the end of the month, a bookkeeper named Lars has to go over what an online coaching business billed and what its customers paid. The business keeps its products and billing in GoHighLevel, and Lars works with Claude.

MakeBox for GoHighLevel, a Claude marketplace plugin that connects the GoHighLevel CRM to Claude through MakeBox MCP, includes a skill suited to this: makebox-ghl-commerce-finance. It reviews GoHighLevel products, invoices, payments and commerce information in an authorized workspace. Invoices and payments are the two record types Lars needs for his month-end look, and products and commerce information fall under the same skill. The skill is described as reviewing these records, and it applies to a workspace that is authorized, so the coaching business's workspace has to meet that condition.